A logistics company keeps an audit dashboard for the Claude assistant in its dispatch team's Slack channels. After an admin switched a channel's model, the developer searched the log for a field called `model` and found nothing.

The change was recorded under another name. In Claude Tag (API in beta, Claude Enterprise organizations only), a setting change on a Slack channel or workspace produces the Activity Feed event `ccr_agent_updated` while the Compliance API is on. Its `updated_fields` uses feed-specific names, so the dashboard needs a lookup:

```python
FEED_NAME_TO_SETTING = {
    "slackbot_version": "enabled",
    "system_prompt_addendum": "instructions",
    "default_model": "model",
    "default_environment_id": "environment_id",
    "guest_policy": "guest_policy",
    "self_sleep": "reply_mode",
    "wake_level": "reply_mode",
}
```

Two entries in this Python map point to `reply_mode`, because each reply mode change lists `self_sleep` and `wake_level` together. The dashboard should collapse that pair into one change.